The catalog refresh in the `seo-ai-visibility` skill (Anthropic's Small Business plugin) tells Claude to save the originals before the first write: a CSV of the current values, "always, no exception." It also forbids touching price, inventory, variants or publish status, because the skill edits how products are described and nothing else. Its sample approval prompt shows both rules to the owner:

```
Not touching: prices, inventory, variants, collections, publish status
Reversible: Yes — original values saved to catalog-backup-2026-07-27.csv
```